A wrong assumption about a role's compensation or required credentials costs more than asking the user a question. That reasoning is why Claude is instructed not to fill in any intake field by guessing just to skip a question. The rule belongs to the role intake, the information-gathering phase that opens the job-post-builder skill in the Small Business plugin from Anthropic.